No HIPAA eligibility, and no Zero Data Retention (ZDR) eligibility apart from one self-hosting case: this is the data handling status of Claude Managed Agents (beta). The HIPAA part applies across all sub-features of the product. The ZDR part leaves out self-hosted Managed Agents under Legacy ZDR, in which you run the service and keep session data yourself. In terms of API paths, the status applies to `/v1/sessions`, `/v1/environments` and `/v1/agents`.